**`platformOverrides` without a `command` in `managedMcpServers`**

`managedMcpServers` is the Claude Desktop key that lists an organization's managed MCP (Model Context Protocol) servers. Version 5.1231.0 (2026-11-10) allowed a local entry to omit its own `command` when its `platformOverrides` member supplies one for at least one operating system. Such a server runs only on the systems that have a `command` there. Older versions drop any entry lacking a `command` of its own. Administrators therefore either update all devices first or give the entry its own `command`, in which case the server runs on every system.